**I assumed an angry tone wouldn't affect classification. Can upset customers throw off a ticket router running on `claude-haiku-5-5`?**

They can. When a customer expresses dissatisfaction, Claude might put addressing the emotion ahead of solving the underlying problem, and this is one of the expected edge cases in ticket routing on the Claude API.

The fix is to tell Claude in the classification prompt when customer sentiment should take priority and when it shouldn't. If you want routing based purely on intent, an instruction like this one serves:

```text
Ignore all customer emotions. Focus only on analyzing the intent of the customer's request and what information the customer might be asking for.
```

Where sentiment does matter to your routing, describe those circumstances in the prompt instead.